**E2e plugin in the Claude plugin marketplace: questions and answers**

**Q: What is the E2e plugin, and what does it put on my machine?**

E2e is a plugin listed in the Claude plugin marketplace at claude.com/marketplace/plugins/e2e. Its listing describes its purpose in a few words: "Write, run and debug tests." Two things happen as part of its setup. The plugin installs e2e@0.26.1, meaning version 0.26.1 of e2e, in Claude's plugin cache, and it starts the e2e MCP server. The version is spelled out exactly in the listing, so 0.26.1 is the one named for installation.

**Q: I'm a bit protective of my repo. A teammate warned me that once E2e is added, it just starts dropping test files and config into the project without checking with me. Is that right?**

Your teammate's warning doesn't match the plugin's own description. According to its listing in the Claude plugin marketplace, the E2e plugin asks first before several kinds of action. It asks before saving a telemetry ID, and it asks before installing other tools. It also asks before writing config, skills, tests or reports. The listing's wording is: "Asks before saving a telemetry ID, installing other tools or writing config, skills, tests or reports." Test files and config both appear in that list.

**Q: E2e plugin: three pieces, one of them local. Correct?**

Yes. The E2e plugin's listing in the Claude plugin marketplace shows three items under "What's included." The first is a component named E2e, which is labeled "Runs on your computer." The second is create-verification-skill, which generates a verification skill and a feature map for a project. The third is named e2e, in lowercase, and it covers writing, migrating, running and debugging end-to-end tests. The capitalized E2e component is the one that carries the label about running on the user's computer.

**Q: We use several different coding agents on one app, and each has to work out how to start it and check that features work. Does the E2e plugin have anything for that?**

It has create-verification-skill. This item in the E2e plugin, from the Claude plugin marketplace, generates two things on top of e2e: a project-local skill named on the pattern `verify-<app>`, and a feature map. The stated aim is that any coding agent can then launch the app, run a smoke doctor check, exercise features over e2e mcp or through tests, and keep evidence. The listing says "any coding agent," so the generated skill is described as usable by more than one particular agent.

**Q: I've assumed the e2e part of the E2e plugin only handles browser tests for websites. Am I wrong?**

That assumption is too narrow. The e2e item included in the E2e plugin, as listed in the Claude plugin marketplace, covers end-to-end tests for four kinds of app: web, mobile, desktop and Electron. For those, it writes, migrates, runs and debugs tests with e2e. The tests mix two elements, agent.act goals and locator assertions. Beyond working on test suites, the same item drives apps live over e2e mcp. Web testing is therefore one of four listed targets.